**Two separate controls: capability and hard work**

Amara leads a small mobile team that has hit a usage constraint in Claude Code. Her developers like the most capable model available, and she assumes the only way to spend less is to give it up. A colleague holds a different misconception: he expects a higher setting to make a model smarter.

Claude Code's effort level answers both of them. Effort is a dial for cost and token usage whichever model is in use, so Amara has something to adjust besides the model. It governs how hard the model works and leaves what the model knows unchanged; capability is determined by the model chosen.

Her team should match effort to each task's complexity, for example by typing `/effort` and using the slider. A mismatch adds cost in both directions, whether the level is too high or too low.